**Choosing which browser tab an action affects**

By default, a `navigate` or `read_console` call in the Claude Messages API's browser toolset works on the active tab. That default applies when the input leaves out the field that names a tab. To load a URL in a particular tab, or to read that tab's console output, the input identifies the tab explicitly. `BrowserNavigateInput` and `BrowserReadConsoleInput` both declare the field for this purpose, `tab_id`, in the same way:

```
tab_id: optional string or null
```